**Missing punch-out: unknown rather than a guess**

A worker clocks in, and the timesheet shows no matching clock-out. How many hours should that row carry? None are estimated: the hours are marked as unknown. The rule applies while timesheets are normalized into one row per person per day, and it is listed among the rules that keep the hours honest. Claude receives it from the payroll-prep skill of the Small Business plugin by Anthropic.